**My Claude tool runner never terminates now that I edit its state on every pass. What did I break?**

You removed its natural exit. The SDK tool runner (beta) leaves the loop when a message has no tool calls and you haven't modified the message history. Editing state unconditionally can keep that exit from being reached. Put your changes behind a condition, and leave state untouched on a turn with no tool calls.

Add a hard limit as well, so a mistake can't run indefinitely. The name varies by SDK:

| SDK | Setting |
| --- | --- |
| Python, TypeScript | `max_iterations` |
| C#, PHP | `maxIterations` |
| Java | `.maxIterations()` |
| Go | `MaxIterations` |

In Python, for example, pass `max_iterations=10` to `client.beta.messages.tool_runner()`.